**Ranking usage rows by a different metric**

By default, rows from Get Token Usage By Dimension, a beta endpoint of the Claude API at `GET /v1/organizations/analytics/usage`, come back with the highest total token count first. A report can instead rank by `output_tokens`, `requests` or `uncached_input_tokens`, or follow `time`, which needs `time_bucket_width` to take effect. The parameter for that choice is `order_by`, whose default value is `total_tokens`. To put the lowest values first, set the `order` parameter to `asc` in place of its default, `desc`.

```
GET /v1/organizations/analytics/usage?starting_at=2026-04-01T00:00:00Z&group_by[]=api_key_id&order_by=output_tokens&order=desc
```